**404 on the shares endpoint for a Plugin that exists**

*Plugin ID is right. Key works. Claude Enterprise. `GET /v1/organizations/plugins/{plugin_id}/shares` returns 404. Why?*

Check who owns the Plugin. List Plugin Shares, part of the Claude Plugins API, applies to member-owned Plugins, whose owners share them with the organization, an RBAC Group, or one member. An organization-owned Plugin has installation settings instead of shares, so this path returns 404 for it even though the Plugin exists.

If the Plugin is member-owned, look at the `organization_id` query parameter next. Passing an organization that your key isn't allowed to read, or a child organization where the Plugins API is not available, also produces a 404.